**Recruiter here. What ATS does the HR plugin in Anthropic's knowledge-work-plugins repo hook up to?**

None is included. The `human-resources` plugin has an ATS connector category, referred to in its files by the placeholder `~~ATS`, but it ships no MCP server for it. What it gives instead is a list of four options: Greenhouse, Lever, Ashby and Workable. The placeholder `~~ATS` stands for whatever tool you connect in that category, and any MCP server in the category works, so you supply the connection for the ATS your team uses.